**`span.model_request_end` and `agent.custom_tool_use` side by side (Claude Managed Agents)**

`span.model_request_end` and `agent.custom_tool_use` are two events on a Claude Managed Agents session stream, and they serve different ends:

| Event | Role |
|---|---|
| `span.model_request_end` | carries usage |
| `agent.custom_tool_use` | signals a custom tool call that runtime code must handle |

A client reads the first to learn what a session consumed. The second calls for handling on each occurrence, every time the agent invokes a custom tool.